**When Okta users get provisioned in Claude**

The moment a person is provisioned in Claude through Okta differs by method. Under JIT provisioning it happens the first time they log in with single sign-on (SSO). Under SCIM provisioning, which only Enterprise plans and eligible Console organizations have, Okta handles it automatically once they are assigned. In either case the admin first decides who should have access, adding individual people or whole Okta groups in the Assignments tab of the Okta app for Claude.